The `jwks` field of an Anthropic federation issuer controls how Anthropic obtains the signing keys of a SPIRE trust domain for Claude API federation. With `{"type": "discovery"}`, Anthropic fetches `/.well-known/openid-configuration` from `issuer_url` and follows the `jwks_uri` it returns, so SPIRE's OIDC Discovery Provider must be public. With `{"type": "inline", "keys": [...]}`, the keys are registered directly, which suits a provider the public internet cannot reach but requires an update whenever SPIRE rotates keys.

```json
{
  "name": "spire-prod",
  "issuer_url": "https://oidc-discovery.prod.example.com",
  "jwks": { "type": "discovery" }
}
```